A game developer named Ines duplicates her whole project folder before asking Claude Code for any large change, in case she dislikes the result. Today she forgot, and a refactor of the inventory system went in a direction she doesn't want.

Claude Code had already saved a way back. It takes a checkpoint automatically at every prompt she sends, and one command rolls back to an earlier checkpoint:

```
/rewind
```

Ines can use it to return to the point before the refactor request, with no spare folder needed.

Work that is already committed is a separate case. If she had committed the refactor before changing her mind, the right tool would be an ordinary `git revert`.